**Token-triggered resizing in Claude vision**

The visual token limit can make Claude resize an image whose sides are both within the edge limit, the maximum length allowed per side. Missing this is the most common cause of misaligned coordinates on the Claude API. Take an A4 page scanned at 130 DPI, which measures 1075×1520 pixels. Each side is below the standard tier's 1,568 px, yet the cost is `39 × 55 = 2145` visual tokens, more than the 1,568 allowed, so a standard-tier model resizes it to 924×1307.